`created_at`, `updated_at` and `archived_at` are the time attributes of each vault in the `items` list of `anthropic_beta_vaults`, a data source in the Anthropic Terraform provider. All three have the type String. Both `created_at` and `updated_at` are timestamps in RFC 3339 format. The `archived_at` attribute gives when the vault was archived, and it is null for a vault that is not archived.

```hcl
data "anthropic_beta_vaults" "all" {}

output "updated" {
  value = data.anthropic_beta_vaults.all.items[*].updated_at
}
```